**Plan mode shouldn't have write access. I've always just sent a shorter `tools` array for those turns. Still fine?**

Not on models with preserved thinking, which include Claude Opus 5.5 and Claude Fable 5.1. There the Claude API records the set of `tools` in the `signature` of every `thinking` block, so swapping the list in place edits the conversation, and earlier reasoning is lost or the request fails. Leave `tools` as first declared. Withdraw the write tools with `tool_removal` when plan mode begins, and re-offer them with `tool_addition` when it ends. Read-only mode gets the same treatment. The instructions that describe the mode belong in an appended message, since replacing the system prompt in place would be a second edit.